A QA tester receives a bug ticket containing three long identifiers with no labels. They were copied from the change history of an agent's notes, and he needs to work out which one goes where in a follow-up request.

The prefixes settle it. In responses from List Memory Versions on Amazon Bedrock, a beta Claude API endpoint, each kind of object has its own:

```json
{
  "id": "memver_011CZkZBJq5dWxk9fVLNcPht",
  "memory_id": "mem_011CZkZ9X2dpNyB6YbtxvB6e",
  "memory_store_id": "memstore_01Wf3kQ8tZxB2mVr7HcJ4aNd"
}
```

An ID that starts with `memver_` names a single version, meaning one recorded change. One beginning with `mem_` names the memory that the version belongs to, and `memstore_` marks the store holding it. The tester puts the `memstore_` value in the URL path and the `mem_` value in the `memory_id` query parameter. That filter follows renames and keeps working after the memory is deleted.